Before combining Claude Code's admin settings sources, an administrator should check whether developers are able to create or change an MDM policy or managed settings file on their own machines. If they can, merging should stay off, because merging brings entries from lower sources into the policy, `permissions.allow` rules among them. The managed setting in question is `managedSourcesBehavior` (v2.1.242 or later): its `"merge"` value suits only machines where developers lack that access, and its default is `"first-wins"`.